**Q: I've sorted out the generators and predictors for Binder Gauntlet, but a colleague mentioned analysis software too, including something called ipSAE. What's on that list?**

Besides the design and prediction programs, the guide for Anthropic's `binder-gauntlet` skill, which designs and checks de novo miniprotein binders, lists six analysis items to install:

- TM-align or US-align
- DockQ
- DSSP
- freesasa, or another solvent-accessibility library
- Biopython
- an ipSAE script

ipSAE is the interface predicted-aligned-error score of Dunbrack, 2025. Two of the entries leave you a choice: either TM-align or US-align will do, and freesasa can be replaced by a different solvent-accessibility library. As with the other Binder Gauntlet tools, these are installed before the session starts.